A design agency is opening a second studio, and Tomás, its network engineer, wants the new studio's addresses approved alongside the main office's. His first instinct is to send only the new address range to the Claude API.

That would drop the main office. The beta endpoint for this job is Replace IP Allowlist:

```
POST /v1/organizations/ip_allowlist
```

It replaces the organization's IP allowlist, its list of IP address ranges, with a new list in one atomic write, meaning the change is applied as a single unit. Any range the request leaves out is removed. Tomás therefore has to send the complete list he wants to end up with: the main office's range and the new studio's range together. He can read the current list first with `GET /v1/organizations/ip_allowlist`.

The replacement does not turn enforcement on or off. Whether the list is enforced stays as it was before the request.